**Question:** My manager opened a ticket titled "migrate integration for the Claude rebrand." How much engineering time should I estimate?

**Answer:** The rebrand itself called for no code work. When Anthropic unified its developer offerings under the Claude brand on September 16, 2025, the developer interfaces stayed the same. API endpoints, headers, environment variables, and SDKs did not change, and existing integrations continued working without any changes. What did change was naming and URLs across the platform and documentation: Anthropic Console became Claude Console, Anthropic Docs became Claude Docs, and Anthropic Help Center became Claude Help Center. You could narrow the ticket to refreshing those names and links in your internal documents, and leave the integration code alone.